**Need the raw event payloads for a Managed Agents session, in server order. Console option?**

Yes: the Events tab in the Inspector, the side panel of the Claude Console's session viewer for Claude Managed Agents (beta). It lists each raw event on the current thread in the sequence the server sent them, and selecting one displays its JSON. The list covers the thread you are viewing, so switch threads to see another one's events.

Some messages also offer a Deltas view, which shows the message's event deltas. That view exists for a message that streamed while you had the page open.